The voice assistant inside a video editing app can trim, fade, caption, and export, about 90 commands in all, each with arguments that must match a schema. On Claude Opus 5.5, the developer built a router that guesses which handful of commands to send, because a request there can have only 20 strict tools, meaning tools that use strict tool use to hold their calls to a schema.

Claude Opus 5.6 has higher schema complexity limits, and one request can have 256 strict tools. All 90 commands fit, so the router can go. Two checks come with the move. Claude Opus 5.6 returns a 400 error for most keywords outside JSON Schema, such as `nullable`. A rare mismatch can also end with the stop reason `schema_enforcement_failed` (an error on Amazon Bedrock), so check before running the call.